**What should come back when Claude asks to look at its memory? The folder case and the file case confuse me.**

The Claude Cookbook's sample Python handler for the Claude API's `memory_20250818` tool covers both with the `view` command. When the input has no `path`, it defaults to `/memories`. For a directory, it returns the sorted entry names, one per line, with a trailing slash on subdirectories, or `(empty directory)` when there is nothing inside. For a file, it returns the contents with a line number, starting at 1, in front of each line:

```python
return "\n".join(f"{i + 1:4d}\t{line}" for i, line in enumerate(lines))
```

A path other than `/memories` that doesn't exist gets an error string.